**Q: Which reports can I pull from Zoho Books through Claude?**

Four key reports are named in the Claude marketplace listing for the Zoho Books plugin: Profit and Loss, Balance Sheet, Cash Flow and Aging. After connecting Zoho Books to Claude, you ask for the report you want in the chat, and you can request it for any period. Reports can also be compared across periods. For instance, you might ask for this year's Profit and Loss and have Claude compare it with last year's.